# Timeline: an hour of sticky routing on a Claude conversation

An agent on the Claude API uses message threads (beta, header `message-threads-2026-08-12`) with server-side fallback. A thread keeps one model, so a turn written by a fallback model is delivered but never stored, and its `id` can't be continued. The times below show one possible sequence.

**10:00.** The agent sends a create request with `fallbacks`, and a fallback model answers. Sticky routing starts after a fallback on a create request or on a request without `thread`. For about an hour, later create requests for this conversation that include `fallbacks` might go directly to the fallback model, with no attempt on the requested model.

**10:05.** The agent resends the full conversation in a create request with `model`, `fallbacks` and everything else unchanged, which is what the SDK thread helper does. This request is stored only if the requested model answers. Sticky routing sends it to the fallback model, so nothing is stored and the hour restarts.

**10:10 to 10:40.** The pattern repeats. Each answered turn restarts the hour, and each turn uploads the whole conversation.

**10:45.** The agent takes the other option and creates a new thread on the fallback model itself, leaving `fallbacks` out. The API stores this thread at once, and the thread stays on that model.

**10:50.** A continue request goes out with only the new messages.

Two conditions would have changed the story. A continue request never starts sticky routing and never uses it, so a fallback on a continue request at 10:00 would not have begun the hour. Sticky routing also doesn't apply when the organization or workspace uses zero data retention or customer-managed encryption keys.